Anthropic.GoogleCloud is the Google Cloud provider package of the Anthropic C# SDK, and its name is written without a space or dot between Google and Cloud. It is separate from Anthropic.Vertex, which is the Vertex AI provider. Both packages belong to the anthropics/anthropic-sdk-csharp workspace, and Anthropic.GoogleCloud records its release notes and version history in a changelog of its own.